**Invoking `/ai-governance-legal:aia-generation`**

The `aia-generation` skill in Anthropic's ai-governance-legal plugin (repository anthropics/claude-for-legal) is run as a slash command. Its argument either describes the use case or system or passes a triage result:

```
/ai-governance-legal:aia-generation "AI résumé screening for HR"
```

It is also meant to trigger when a user says "impact assessment for", "assess this AI use case", "run an AIA", "generate an AIA", "we need to document this AI system" or "AI risk assessment for X", or after a conditional triage result. AIA stands for AI impact assessment.